A `memory_store` resource has two special rules in Claude Managed Agents (beta). First, it attaches to a session at session-create time only (`POST /v1/sessions`), so AddResource, the operation at `POST /v1/sessions/{session_id}/resources`, cannot add one later. Second, it is the single resource type that self-hosted environments accept, and there too it must be supplied at creation. The other resource types, `file` and `github_repository`, are rejected in self-hosted environments.